**We send everything through one synchronous Claude API path. Is that wasteful?**

*Our app has a chat UI and also some back-office jobs. They all share the same call. I don't want to degrade answers to save money.*

Probably, yes. Sort your traffic with one test: is a person waiting for this response? Requests where someone is waiting, such as your chat UI, stay on the interactive path. Every request nobody is waiting on should move to the Batch API, which charges 50% less per token and returns results any time within 24 hours. Batching counts as a free win on the Claude Platform because it lowers spend without touching quality; the cost is only the delay. One caveat: it doesn't combine with fast mode, message threads, or Claude Managed Agents sessions.